**MotherDuck integration for Claude: any tools for listing or searching what's in the warehouse?**

Yes. The MotherDuck integration in the Claude marketplace, which connects AI assistants to a MotherDuck data warehouse, includes five such tools among its set:

- `list_databases`
- `list_shares`
- `list_tables`
- `list_columns`
- `search_catalog`

Four of these names begin with `list_` and refer to databases, shares, tables and columns. The fifth, `search_catalog`, is named for searching rather than listing. They sit alongside the integration's query tools and its tools for Dives, the interactive visualizations that users can save and share.